Interactive tools aimed at specific legal tasks, with trackers and dashboards as examples of the form they take, are collected in one gallery for Claude users who do legal work. Anthropic calls these tools artifacts. Its changelog announced the collection as an addition to Claude for Legal, and it is known as the Claude for Legal gallery of artifacts.